Claude for M365 slows Office down less when requests are narrow and small. Give Claude only what the task needs: name the sheet and the range, or copy the sheets you need into a new workbook and work there. For large changes, ask for one step at a time, splitting a big job into several smaller requests instead of sending it all at once.